**The CDN version of the Zoom plugin's session join example**

The CDN version of the session join example in the Zoom plugin (partner-built, anthropics/knowledge-work-plugins) is an HTML page that loads the Zoom Video SDK with a script tag. Its `init()` function follows the same sequence as the NPM version: initialize the client, join the session, get the media stream. The values `'topic'`, `'JWT'` and `'User'` are placeholders. Event setup and media start come afterwards, unchanged from the NPM code.

```javascript
async function init() {
  await client.init('en-US', 'Global', { patchJsMedia: true });
  await client.join('topic', 'JWT', 'User');
  stream = client.getMediaStream();
  
  // Set up events and start media
  // ... (same as NPM version)
}
```